Must every Agent Skill for Claude carry an -ing name such as `processing-pdfs`? No: that gerund form is a suggestion, and two other styles are acceptable. An author can put the topic first and describe the work as a thing, which gives `pdf-processing` or `spreadsheet-analysis`. An author can also open with a bare verb, which gives `process-pdfs` or `analyze-spreadsheets`. The first style is the noun phrase and the second is the action-oriented name. Mixing styles inside one collection of Skills is the thing to avoid.